**The SDK thread helper and Claude API refusals**

The SDK's thread helper, used with message threads on the Claude API, starts another thread automatically after a refusal, meaning a response with `stop_reason: "refusal"`. Code that manages message threads without the helper has to take the same step itself. The rule has an exception for a declined summary, where the refused call is the one that writes a summary of the conversation.